Amazon is an investor in Anthropic, and Anthropic disclosed that fact in a footnote when it introduced a way for enterprises to run Claude on premises using infrastructure that AWS builds and operates. In that offering Claude is served through Amazon Bedrock inside the customer's data center. The announcement carrying the disclosure was for Claude via AWS AI Factories.